A privacy program manager reviewing supplier paperwork notices that his company argues differently depending on which side of a contract it sits on. Before running a supplier's data processing agreement (DPA) through an automated review, he wants to know whether the review will take the right posture.

The `dpa-review` skill in the `privacy-legal` plugin, part of Anthropic's claude-for-legal repository, has a different aim in each direction. On a vendor DPA, its goal is to protect data. On a customer DPA, it defends operational flexibility. One skill covers both cases, and the direction is auto-detected or can be asked about.

He passes the supplier's agreement to the command:

```
/privacy-legal:dpa-review [file]
```

Because this is a vendor DPA, the term-by-term review against the team's playbook aims at protecting data. The proposed redlines remain a draft for a lawyer to review.